**Does a million tokens still hold 750,000 words on Claude Haiku 5.5?**

*My rule of thumb has always been 750k words per 1M tokens. Can I plan around that for Haiku 5.5's context window?*

That ratio describes models that came before the current tokenizer, which is the component that divides text into tokens. The current one was introduced with Claude Opus 4.7, and Claude Haiku 5.5 uses it. On this tokenizer, 1M tokens corresponds to roughly 555k words, or about 2.5M Unicode characters.

Since Claude Haiku 5.5 has a 1M token context window, plan for around 555k words. A 700k-word collection would sit under the older estimate of 750k but exceed the current one. These figures are approximate.